A game studio writes tavern dialogue for its characters with Claude, and it adjusts a randomness dial away from the default to change how lines come out. When the studio switches from Sonnet 4.6 to Claude Sonnet 5.5, those requests are rejected.

The dial is `temperature`, one of three sampling parameters alongside `top_p` and `top_k`. On API version `2023-06-01`, Claude Sonnet 5.6, Claude Sonnet 5.5, Claude Sonnet 5 and Claude Haiku 5.5 reject non-default values of all three. Their rule differs from that of Opus 4.7 and later Opus models, which return a 400 even for the default value.

The studio's fix is to delete the setting for Sonnet 5.5. With the `anthropic` Python SDK 1.x, passing it through `extra_body` gets past the method signature, but the custom value still reaches a model that rejects it. API version `2026-10-21` rejects the three parameters on every model.